To see Claude Code audit a multi-agent system, fold a single subagent into the main agent and print numbers from before and after, a user can follow the `RUNBOOK.md` of a small sample support agent. That agent has a router plus six subagents, each designed with a known right answer, and it comes in two versions: `app/` before and `single_loop/` after. The sample is `examples/support-desk` in Anthropic's single agent loop kit (anthropics/single-agent-loop-kit).